**Finding which agent, environment and vaults a deployment uses**

ID prefixes show what a deployment (a configured agent instance in the Claude Managed Agents beta) is tied to. An ID starting with `vlt_` is a vault and appears in the `vault_ids` array. One starting with `env_` is the environment, given by `environment_id`. The agent reference is a nested object rather than a bare ID: its `agent_` identifier comes with `type: "agent"` and a numeric `version`, all under the `agent` field.